Invezgo, a connector that links Claude to data from the Indonesia Stock Exchange (IDX), supplies several kinds of price and trading data for Indonesian stocks. It offers price charts in both real-time and historical form. It also provides intraday data, the order book, the order queue and running trade. These items appear together as the first entry under market data in the connector's Claude marketplace listing.